A Claude Enterprise organization can start resyncing its members and groups even though the admin ran the sync in a different organization. This occurs when several SCIM-provisioned organizations have a common parent organization, and being a sandbox organization under that parent is no exemption. A manual resync in any one of them sets off the rest, because SCIM resyncs cascade across child organizations.